New sessions at Kenji's robotics startup start fine. Sessions that a developer comes back to after lunch never do, and waiting doesn't help.

Kenji runs on-demand runners in a Claude Code self-hosted environment, in public beta on Team and Enterprise plans. A session is re-opened when its user sends a message after its runner has exited. One cause of re-opened sessions staying **Queued**, showing **Failed** or making the `spawn-runner` hook time out is a hook that names or deduplicates workloads by session ID:

```bash
name="runner-${CLAUDE_RUNNER_SESSION_ID}"
```

The re-opened session's spawn request carries the same session ID with a new order ID, so the hook builds the same name. If nothing removed the first workload, the hook creates no new one and no runner starts. Every later request for that session ends the same way. The hook should key on `CLAUDE_RUNNER_ORDER_ID` instead.